# How to Run the Promptfoo Evaluation for the Claude Cookbook Ticket Classifier

Promptfoo is an open-source toolkit for evaluating large language models, and it automates prompt testing over multiple configurations. The Claude Cookbook guide "Classification with Claude" (May 19, 2024) includes a ready-made Promptfoo setup for its insurance support ticket classifier, so that evaluation is not confined to the notebook. Three prompts are tested:

- **Simple**, which classifies without retrieved examples or written reasoning.
- **RAG** (retrieval-augmented generation), which adds similar labeled tickets to the prompt.
- **RAG w/ CoT**, which also asks for chain-of-thought reasoning ahead of the label.

## Steps

1. Move into the evaluation directory:

   ```bash
   cd ./evaluation
   ```

2. Complete the setup instructions in `./evaluation/README.md`.
3. Check which model the configuration targets. The checked-in configuration and `data/results.csv` come from `claude-haiku-4-5`, tested at temperatures 0.0, 0.2, 0.4, 0.6 and 0.8. Current Claude models do not accept `temperature`. If you are running on Claude Haiku 5.5, delete the temperature lines and compare models in their place.
4. Run the evaluation. Every configuration sees the same 68 test examples, which keeps the comparison fair, and each prediction is automatically checked against its ground truth label for a pass or a fail.
5. Return to the Python notebook, which loads the results with pandas and counts the "PASS" entries per column:

```python
import pandas as pd

promptfoo_results = pd.read_csv("./data/results.csv")
result = (
    promptfoo_results.iloc[:, 2:].astype(str).apply(lambda x: x.str.count("PASS")).sum()
    / len(promptfoo_results)
    * 100
).sort_values(ascending=False)
print(result)
```

The output is one pass percentage for each configuration, sorted from highest to lowest.